Cross-checked research or a 500-file migration can outgrow a handful of subagents in Claude Code. For such jobs, Claude can write a script that runs many subagents and tests their findings against one another. A new script is not always needed, since running a bundled one is also possible. Either way, the feature is dynamic workflows.